At a travel startup, three product managers have privately asked the data assistant near-identical questions, and their team lead only found out by accident. She is deciding where those conversations should happen.

Anthropic's data team recommends keeping the agent in shared Slack channels and keeping the work in threads instead of DMs. Its August 13, 2026 article on Claude Tag, the basis of Anthropic's data analytics agent in Slack, reports that its most effective threads usually include several people, who supply ideas and context while Claude handles the legwork.

The team gives three benefits of open threads. People reading along learn what broke, why, and how it was fixed, without anyone writing a summary. Anyone who knows something useful can jump in and contribute. The thread also remains as a reviewable historical record.